# Troubleshooting: surprising events on a TypeScript SDK `MessageStream`

These entries apply to the `MessageStream` object that streaming helpers return in the Anthropic TypeScript SDK.

**My `streamEvent` handler sees fewer events than my `for await` loop.**
The handler receives a snapshot, the accumulated `Message`, as its second argument. Until `message_start` arrives no snapshot exists, so `streamEvent` stays silent for anything earlier. Both `for await` and `.toReadableStream()` do yield those early events, so use one of them if you need the full sequence.

**My handler received an event type that I don't recognize, and the snapshot did not change.**
That is expected. When the API sends an event whose type your SDK version doesn't know, `streamEvent` passes it through as received and leaves the snapshot as it was.

**My loop processed several events and then threw.**
The stream failed partway. A `for await` loop yields the events that arrived before the failure and then throws the error. Wrap the loop in `try`/`catch` and expect that part of the output has been handled already.

**`contentBlock` never fired for a block that was cut off.**
On beta streams only, with `resumption` enabled and the `resumption-2026-10-08` beta, a cut-off block fires `incompleteContentBlock` in place of `contentBlock`. The handler receives a `BetaIncompleteContentBlock`. Look for the block in the message's `incomplete_content`, since it moves there from `content`.

**`finalText()` is missing text or rejected.**
Under that same `resumption-2026-10-08` beta setup, `finalText()` leaves out the text of the cut-off block. If the message holds no other text, the promise rejects. The response that resumes the turn repeats the block.